A backend developer prefers to keep the server and each web app in its own terminal while she edits code, rather than launching everything with one script. The entertainment demo in the anthropics/commerce-agents repository, ACME Tickets, can be started piece by piece. She first runs `npm ci` in `examples/`, which installs the npm workspace that holds the web apps. Then she starts the parts she needs:

```bash
uvicorn entertainment.api.main:app --app-dir examples --reload --port 8003
(cd examples/entertainment/storefront-web && npm run dev)     # :3003
(cd examples/entertainment/merchant-web && npm run dev)       # :3103
```

The `uvicorn` line starts the API on port 8003. Running `npm run dev` in `examples/entertainment/storefront-web` serves the storefront on port 3003, and the same command in `examples/entertainment/merchant-web` serves the merchant portal on port 3103.